# Acceptance criteria for MCP tunnel change tickets (Claude Enterprise, Docker Compose)

Use the block that matches the change. An *install* is one deployment of the tunnel stack. The *test call* is a real tool call made in claude.ai through a connector that points at the tunnel. The evidence comes from `request completed` lines in the log of `mcp-proxy`, the stack's proxy.

## Ticket type A: first install of a new tunnel

- [ ] A test call was made through the connector.
- [ ] The log has a `request completed` line from the time of that request.
- [ ] Its `status` is `200` or `202`, which proves that the tunnel works.

## Ticket type B: another Docker Compose install of an existing tunnel

- [ ] The log that was read belongs to the new install.
- [ ] That log shows `request completed` with `200` or `202`.
- [ ] If it didn't at first, the test call was repeated until it did.

A successful line on an older install doesn't close this ticket.

## Ticket type C: checking a tunnel on several hosts or clusters

- [ ] The log was read on each host or cluster.
- [ ] The test call was repeated until every log gained a new line.

One exception applies. When the procedure being followed names the install to test, the ticket records that install and checks it.

## Ticket type D: removing a tunnel

- [ ] The organization no longer needs the tunnel.

That condition is the only ground for removal. A passed test on a type A, B, or C ticket is no reason to attach a removal step.